**What does "orchestration mode" actually change in a Claude API agent?**

*I keep seeing this term in agent examples. Is it just another name for giving Claude subagents?*

It describes when the subagents get used. An orchestration mode is a switch that holds for a whole session. With it on, the model is directed to bring maximum thoroughness to each substantive request: it first scouts the task on its own, then by default splits the work across parallel subagents through an orchestration tool. With it off, that tool is still there, but it falls back to per-request opt-in, so a fan-out has to be asked for each time. You toggle the switch with mid-conversation system messages, which need a model and platform that support them.